**How an MCP server learns protocol version, capabilities and client identity**

A server implementing Model Context Protocol (MCP) 2026-07-28 may need to know which protocol version a request uses, which capabilities apply and who the client is. Remembering these details from an earlier request on the same connection is not allowed, because the specification prohibits that reliance with a MUST NOT. MCP is stateless, so the client repeats this metadata with each request it sends. The place in the request where it appears is the `_meta` field.